A purchasing manager at a pump factory has assembled drawings, quantities and a cover note for three casting suppliers. Before sending it, she wonders which missing line would make the most difference to what comes back.

Anthropic's Claude for Manufacturing plugin addresses this in `bid-comparability.md`, a reference file of its supplier-quote-request skill. The file points to the response specification, a mandated format in which every supplier must return its bid. It calls this "The highest-leverage line in the whole package" and says it is also the one most often left out.

Its reasoning is that suppliers left to choose their own format reply in shapes nobody can compare. To fill the gap, she would mandate a bid structure, a commercial basis and a response schedule, and state what happens to a bid that arrives in a different shape.